# Zero data retention, Messages API traces, and Managed Agents

Zero data retention is compatible with Full content, the OpenTelemetry content mode that puts model prompts and responses in spans. For Messages API requests, the Claude API keeps the exported content in memory only, up to the point where it delivers that content to the destination. Claude Managed Agents is an exception: it isn't eligible for zero data retention, and using OpenTelemetry leaves its data retention unchanged.